`entry.result.type` is the field to test while looping over Message Batch results in the Anthropic TypeScript SDK. A Message Batch is a set of Messages API requests sent to the Claude API together, and its results become accessible once `processing_status` is `'ended'`. The value from `results()` is walked with `for await`. For an entry whose type is `"succeeded"`, Claude's reply is at `entry.result.message.content`.

```typescript
const results = await client.messages.batches.results(batch.id);
for await (const entry of results) {
  if (entry.result.type === "succeeded") {
    console.log(entry.result.message.content);
  }
}
```